# Same call, four statuses: how an External Storage delete behaves

In Enterprise Frontier Safeguards (EFS, in beta), Anthropic keeps a record of each customer-owned bucket, called an External Storage. The record is separate from the bucket itself. For an Amazon S3 bucket, one Admin API call deletes the record, shown here with the Python SDK:

```python
client = anthropic.Anthropic()

deleted = client.beta.organization.external_storage.delete(
    "estrg_01SDCCSbTxrXDpWc1phhtcfK"
)
```

The outcome depends on the bucket's status when the call arrives.

| Status | Result of the delete |
| --- | --- |
| `pending_configuration` | Anthropic deletes the record at once. |
| `available` | Anthropic deletes the record at once. |
| `active` | Anthropic refuses the delete. |
| `draining` | The first call returns a 400 error with `external_storage_in_use`. |

The last row needs a follow-up. A bucket is `draining` after the last workspace has detached from it. When the 400 error comes back, get the External Storage and read `status.removal_started`:

- **`false`:** The error's message tells you what to do.
- **`true`:** The removal is under way and can't be undone. Send the delete again every few minutes until it succeeds, which can take about 30 minutes. Contact your Anthropic account team if it's still refused after an hour.

Status isn't the only condition. While your organization's policy lists the bucket, Anthropic refuses the delete, so remove the bucket from the policy first.

Deleting the record also doesn't change one lasting rule. Once a workspace has used the bucket, treat the bucket name, the KMS key and the IAM roles as tied to your organization.